An engineer building a tutoring app already calls Claude Fable 5.2 from her backend. Students wait on long explanations, and she wants to know what to change in her code to get the text out more quickly.

She needs Fast mode, available for Claude Fable 5.2 since Anthropic's announcement of November 9, 2026. Through the API, it is switched on by setting one field on a Messages API request:

```
speed: "fast"
```

With that setting, the request runs in Fast mode, which speeds up Claude Fable 5.2's output by as much as 2.5 times. Anthropic describes it as the same model with a faster setup, so quality doesn't change. She should account for the price as well: Fast mode for Claude Fable 5.2 costs $16 per million input tokens and $80 per million output tokens.